**How to Order the Work in a Zoom Meeting SDK Integration for Unreal**

These steps follow the Unreal lifecycle workflow guidance in the Zoom plugin for Claude, a partner-built plugin kept in Anthropic's knowledge-work-plugins repository. They cover a Zoom Meeting SDK integration in Unreal, where the project reaches the native SDK through a wrapper.

**Before the meeting.** Begin at project startup by initializing the plugin or wrapper. With that in place, initialize the SDK and run the auth sequence, which the guidance places on the JWT/signature path. The join or start flow comes third, after initialization and authentication.

**During the meeting.** Handle in-meeting events through the wrapper's event interfaces. The guidance names these interfaces as the route for event handling once the join or start flow has run.

**After the meeting.** Finish with cleanup. The lifecycle closes by releasing the session and its resources, and the guidance lists this as a step of its own at the end of the sequence.

**While writing each call.** Do not take native SDK behavior as a description of what the wrapper does. The guidance warns: "Some wrapper methods are modified or newly introduced vs native SDK method behavior." Two cases sit inside that warning. A modified method departs from the behavior of its native counterpart, and a newly introduced method is an addition made in the wrapper. Suppose a developer already knows a method from the native SDK and plans to call it from Unreal. The practical response to the warning is to confirm how the wrapper's version behaves before depending on it.